**Q: I assumed `/brainstorm` in Anthropic's Product Management plugin is just an idea generator for new features. Is that all it does?**

No, idea generation is one part of it. The `/brainstorm` command in Anthropic's Product Management plugin works through a product idea, a problem space, or a strategic question with a thinking partner. It supports divergent ideation, assumption testing, and strategy exploration, so it can stress-test existing thinking as well as produce new options.

The frameworks it draws on include How Might We, Jobs-to-be-Done, First Principles, and Opportunity Solution Trees. The topic can follow the command directly, as in the plugin's example:

```
/brainstorm Should we add AI-powered search to our product?
```